What should a chat bot's server send back when something breaks? Hana, a backend engineer at a publishing house, asked this after her bot returned the same vague failure for bad signatures and for crashes.

The Team Chat samples reference in the Zoom plugin for Claude describes a consistent error-handling pattern across Zoom's sample chatbots. The Express `/webhook` route sits inside try/catch:

```javascript
app.post('/webhook', async (req, res) => {
  try {
    verifyWebhook(req);
    await handleWebhook(req.body);
    res.status(200).json({ success: true });
  } catch (error) {
    console.error('Webhook error:', error);

    if (error.message.includes('signature')) {
      return res.status(401).json({ error: 'Invalid signature' });
    }

    res.status(500).json({ error: 'Internal server error' });
  }
});
```

Success returns 200. A caught error is logged with `console.error` first. If its message includes "signature", the response is 401; any other error yields 500. That split gives Hana two distinct outcomes for her two kinds of failure.